Data handling terms for Claude's browser use tool name one applicable endpoint: `/v1/messages` with the `browser` toolset. The tool lets Claude work with webpages in a browser that your application operates, and `/v1/messages` is the Messages API endpoint. Two terms apply there. The tool is eligible for zero data retention (ZDR), subject to restrictions for Covered Models. It is also not covered under HIPAA readiness, although requests that include it are not blocked.